The `--apps` option of `onboard.py`, the orchestrator script in the m5-onboard skill (cwc-makers plugin), has one known name: `buddy`. It resolves to the `buddy/device/` directory, which holds a custom launcher, Hello, the Claude Buddy BLE client and Snake. Any other value is treated as a filesystem path. The shipped apps, Claude Buddy, Snake and Hello, talk over BLE or USB.

```
python3 scripts/onboard.py --apps buddy
```